An App Attest app integration, the Claude Console registration that lets an iOS or macOS app call the Claude API from the device, belongs to exactly one workspace. That workspace is selected at creation, is billed for the app's usage, and can't be changed later. The choice has one further condition: App Attest doesn't work in a workspace where Anthropic Human Review is turned off.